Operating system permissions are the right tool when a folder must never be altered during Code sessions in Claude Desktop on 3P, because the app's read-only setting mainly binds Claude's file tools. A shell command on the device can still modify the folder. In SSH and WSL sessions, shell commands face partial limits only where Claude Code's sandbox is running, and Windows hosts enforce nothing. The view-only setting in question is the value `ro` for the `mode` attribute of an entry in `allowedWorkspaceFolders`.

```json
{"allowedWorkspaceFolders": [{"path": "~/specs", "mode": "ro"}]}
```